Dana maintains internal tooling at a small game studio and wants a setup command for her Claude Code plugin. She has the pieces in mind but not the order: should the file be drafted first, and what happens after it is saved?

The example command `create-settings-command.md`, from the plugin-settings skill of the plugin-dev toolkit in Anthropic's claude-plugins-official repository, lays the work out in four steps. Step 1 asks the user for preferences with the AskUserQuestion tool. Step 2 parses the answers from that tool's result. Step 3 creates the settings file, `.claude/my-plugin.local.md`, with the Write tool. Step 4 informs the user about what was created.

Each step uses the result of the one before it, since the values written into the file come from the parsed answers.